**Q: So I've filled out most of the README template for my agent in Anthropic's agent-sdk-workshop repo, and the last heading says "The edge case to watch". I figured that's where known bugs go, but I'm not sure. What belongs there?**

That heading isn't for a bug list. In the anthropics/agent-sdk-workshop template, "The edge case to watch" describes a scenario where the obvious move is wrong. Your write-up should answer three questions:

- What does a lazy agent do?
- What does a well-prompted agent do?
- Where is the signal hidden in the data?

Set out the situation, contrast the lazy agent's behavior with the well-prompted agent's behavior, and then point to the place in the data where the telling signal is hidden.